A sports-analytics startup hasn't settled on a cloud provider, and its scouting agent must recall each coach's priorities between conversations. The founder asks whether that requirement narrows the choice.

The matching feature is memory stores in Claude Managed Agents, which are collections of text documents an agent carries across sessions. They are in beta on four platforms:

- the Claude API
- Amazon Bedrock
- Claude Platform on AWS
- Claude Models on Google Cloud (Anthropic managed)

The choice narrows if the startup plans to host its own sandboxes: on Claude Platform on AWS and on Claude Models on Google Cloud (Anthropic managed), sessions on self-hosted environments can't use memory stores. Amazon Bedrock works differently in another way, since the agent reaches a store through service-run memory tools rather than a mounted directory, with setup following AWS's documentation.